**Q: I changed `NEXT_PUBLIC_API_URL` while a commerce-agents storefront's dev server was running. When does the new value take effect?**

It takes effect the next time the app is built or its dev server starts, because that is when a web app in the anthropics/commerce-agents examples takes its `NEXT_PUBLIC_` values. The API side is similar: it reads its own variables at startup.

`NEXT_PUBLIC_API_URL` tells a web app where to send its requests and is read in `<app>/lib/api.ts`. Its default is `http://localhost:<API_PORT>`. When you launch one of Anthropic's four demos with `python scripts/run_demo.py <vertical>`, the script sets the variable to the port that the API came up on.